A freelance media buyer named Tobias finished linking his QuickDesign account to claude.ai, opened a new chat and asked for a brand search. None of QuickDesign's tools showed up.

After a successful connection to QuickDesign's remote MCP server, the `quickdesign_*` tools should be available from any new chat. When they are missing after connecting, the QuickDesign skill's troubleshooting guide points to a stale connector cache as the likely cause, and its fix is to remove the connector and add it again.

For Tobias that means removing the QuickDesign entry in claude.ai, then going through the setup once more:

1. Open **Settings** → **Connectors** and click **Add custom connector**.
2. Paste `https://app.quickdesign.io/api/mcp`.
3. Leave authentication as **OAuth** and click **Add**.
4. Log in to QuickDesign if asked, and choose **Allow** on the consent screen.